**`agent_with_overrides` on Create Session**

`agent_with_overrides` is a form of the `agent` parameter of `POST /v1/sessions` in the beta Claude API for Managed Agents. It holds `type: "agent_with_overrides"`, the agent `id`, an optional `version` (omitted for the latest version), and any of `model`, `system`, `tools`, `skills` or `mcp_servers`. Each provided field replaces the agent's value for the caller's use, while the agent resource is unchanged.

```json
{
  "agent": {
    "type": "agent_with_overrides",
    "id": "AGENT_ID",
    "version": 2,
    "system": "Answer in French."
  },
  "environment_id": "ENVIRONMENT_ID"
}
```